Three paragraphs of company history, followed by the answer, with the phone number left in the footer: this is how most small-business pages are arranged, and it is backwards, according to the content rewrite guide of the seo-ai-visibility skill in Anthropic's small-business plugin. The fix it gives is to state the answer in the opening two sentences, because the opening is what machines quote and what people read before leaving if the answer is missing.